An organization in the Claude Console can hold two kinds of credits at once: those it bought and those included with a Claude Max, Ultra or Team plan. On Claude API usage that the plan's credits cover, the included ones are drawn down first and purchased credits come after. Whatever is left of the included amount does not survive the end of the billing cycle. The credits that are spent first and expire each cycle are the plan's monthly API credits.